Returning from two weeks off, analytics developer Noor opens an old remote task and wonders what survived. She recalls a long chat, a job running on a connected service, and some scratch files.

If the VM of a Claude Code cloud session in an Anthropic-hosted environment was reclaimed, reopening the session from claude.ai/code provisions a fresh VM. Two things come back: the conversation history, and tracking of MCP tasks still running on a connector. Other background work that was running or pending is not restored, and neither are files that lived only on the reclaimed VM. For Noor, the chat and the tracking of her still-running connector job are there, while her scratch files are gone, so she asks Claude to recreate the ones she still needs.